Either 11 or 14 models are available for an agent that keeps working during its tool calls, depending on where it runs. The larger count belongs to both Claude Models on Google Cloud (Anthropic managed) and the Claude API, which share the same models. The smaller count belongs to Claude Platform on AWS. All three platforms give the capability Beta status and deliver it through the Managed Agents API as async tools in Claude Managed Agents.